An election-night explainer tool for a regional newspaper logs a new error during load testing: some of Claude's online lookups return the code `too_many_requests`. The developer has been guessing at the ceiling by raising traffic until it fails.

That code from Claude's web search tool means the rate limit was exceeded, and the limit does not have to be found by trial. The Claude Console shows the organization's web search rate limit on its Rate limits page:

https://platform.claude.com/spending/rate-limits

With the real figure in hand, the developer can compare it with the search volume expected on the night. If the limit is too low, the route to a higher one starts on the same page: contact sales from there and request an increase. The page is also worth checking before large Message Batches API jobs, where web search requests are throttled for each organization.